**Q: My API key and environment ID are already in `.env`, so Claude Desktop on my Mac should pick them up for the Managed Agents MCP server, shouldn't it?**

No. Claude Desktop reads neither your shell's environment nor `.env`. For the `managed-agents/mcp-server-typescript` quickstart in Anthropic's claude-quickstarts repository, `ANTHROPIC_API_KEY` and `CLAUDE_ENVIRONMENT_ID` must go in the entry's `env` block. On macOS, add a `managed-agents` entry under `mcpServers` in `~/Library/Application Support/Claude/claude_desktop_config.json`, use absolute paths to `bun` and `src/server.ts`, and restart Desktop:

```json
{
  "mcpServers": {
    "managed-agents": {
      "command": "/absolute/path/to/bun",
      "args": ["run", "/absolute/path/to/managed-agents/mcp-server-typescript/src/server.ts"],
      "env": {
        "ANTHROPIC_API_KEY": "<your key>",
        "CLAUDE_ENVIRONMENT_ID": "<from step 1>"
      }
    }
  }
}
```

The `CLAUDE_ENVIRONMENT_ID` value is the ID returned when you created the environment from `environment.yaml`.